`display_name` in a Claude Tag credential update replaces the current name, and every field left out of the request keeps its value. If the update includes `auth`, that object has to hold the credential's `type`, and the type can't change. Switching to another type takes two steps: delete the credential, then add a new one. These rules apply to `POST /credentials/{credential_id}` under a Bundle's URL in the Claude Tag API (beta, Claude Enterprise organizations only).